**Session persistence in the Agent SDK Kubernetes tier**

Session persistence in the Kubernetes tier (Tier 3) of the Claude Agent SDK hosting cookbook is tied to the life of the pod. While the pod is alive, within the idle-timeout window, follow-up messages resume the conversation exactly as in Tier 1 (local Docker) and Tier 2 (Modal). Once the pod is reaped, its `/data` directory is gone, and the next message on that `session_id` lands on a fresh pod with no history. The cookbook considers this fine for a demo but says production needs durable storage that survives pod recycle.